To have Claude mention the right person during an incident and hold off on a rollback until a human approves, write both requirements down once. Name who should be mentioned when something breaks, and say that a rollback waits for a person's approval. Add links to the runbook and the owner list when the channel doesn't have them yet. All of this belongs in the standing responsibility message for Claude Tag, sent as a new message in the on-call channel.